**Reading a lead's `multiagent_20261001` value key by key**

`multiagent_20261001` is the `type` of the `multiagent` block that a lead agent carries in Claude Managed Agents (beta). In the Python value below, `worker` is a cheaper agent created earlier with `client.beta.agents.create`. `subagents` is enabled and rosters the worker and `{"type": "self"}`, so the lead can delegate to the worker or to copies of itself. `workflows` is enabled and lists the worker alone. Both sub-blocks set `inline_agents` to disabled.

```python
multiagent = {
    "type": "multiagent_20261001",
    "subagents": {"type": "enabled", "predefined_agents": [worker.id, {"type": "self"}],
                  "inline_agents": {"type": "disabled"}},
    "workflows": {"type": "enabled", "predefined_agents": [worker.id],
                  "inline_agents": {"type": "disabled"}},
}
```